**I can't find Jira in Claude's connectors directory**

*Went looking for Jira and Confluence by name in Anthropic's connectors directory and didn't spot them. I guess Claude doesn't support them?*

Claude can reach both, and the entry you want is Atlassian. The Atlassian connector covers Jira and Confluence together, so look for that name instead of either app's name.

This happens because Anthropic's directory is organized by connector, meaning the link between Claude and an outside service, and not by individual application. One entry can therefore stand for several related tools. When a tool you need really has no entry of its own, you may be able to add it as a custom connector instead, provided it comes from a source you trust.